**`sts:GetWebIdentityToken` and `sts:TagGetWebIdentityToken`**

`sts:GetWebIdentityToken` and `sts:TagGetWebIdentityToken` are AWS Security Token Service (AWS STS) actions required by the IAM principal that a Claude Managed Agents (beta) self-hosted worker runs as on Claude Platform on AWS. You grant the pair in a policy that you write yourself. They are needed in addition to the `AnthropicSelfHostedEnvironmentAccess` managed policy, which you attach to the same principal.